Replying in an existing Slack thread became an option for automated Claude Tag posts on September 11, 2026. Until then, the output always appeared as a fresh top-level channel message. The Claude Code 2.1.269 release lifted that restriction for the runs of Claude Tag's scheduled routines in Slack channels.